**Trying renewal by hand before cron takes over**

Before automating certificate renewal for a Docker Compose install of a Claude Enterprise MCP tunnel, the engineer does one manual run. If the install is new, the expected log text is `server certificate not yet due for renewal; skipping`, because renewal happens only in the server certificate's final 30 days (720 hours). The run calls the `setup` service with `renew-cert`, starting from the deployment directory's real path:

```bash
cd /path/to/mcp-tunnel && docker compose run --rm -T setup renew-cert --output=dir:/data --renew-before=720h
```